**The road trip planner client**

The client of the road trip planner quickstart (`managed-agents/roadtrip-planner` in the GitHub repository anthropics/claude-quickstarts) treats a Claude Managed Agents session as a resumable chat backend. It has three pieces: one EventSource on `/api/stream`, the SDK's `accumulateManagedAgentsEvent` helper running in the browser, and one fold that turns the event array into renderable turns. All three live in two files, `src/lib/use-managed-agent-session.ts` and `src/lib/transcript.ts`. The app has no chat framework and no database, because the session's event log serves as the message list.